# How to Read a Credential Error from the Claude API Beta

The Claude API's Beta reference gives each credential-related error its own error details object. These steps show how to interpret one.

**1. Read the `error_code` field.** An error details object always has this field, and each object type fixes it to one string that identifies the error.

**2. Check it against the credential codes.** The reference defines details objects for seven:

- `credential_already_exists`
- `credential_auth_required`
- `credential_host_in_use`
- `credential_host_not_allowed`
- `credential_host_restricted`
- `credential_limit_exceeded`
- `credential_read_only`

**3. Look for `credential_id` on two of them.** `BetaCredentialAlreadyExistsErrorDetails` and `BetaCredentialHostInUseErrorDetails` carry a second field, a string named `credential_id`. It is a credential identifier and starts with `apc_`. In this example the dots stand in for the rest of the identifier:

```json
{
  "credential_id": "apc_...",
  "error_code": "credential_host_in_use"
}
```

The details objects of the other five credential codes list only `error_code`.

**4. For `credential_auth_required`, inspect the update you sent.** This error has HTTP status 400, and its `details` object is `BetaCredentialAuthRequiredErrorDetails`. It means that the update left the secret out and also did one of two things: it let the credential match a request that it did not match before, or it changed a setting in `auth`. Compare the update with the credential's earlier configuration to see which of those two changes it made.